**My dotfiles have `"voiceEnabled": true` for Claude Code. That's still the right way to turn on dictation, isn't it?**

It still works, but it's no longer the form to write. `voiceEnabled` has been deprecated since Claude Code v2.1.92, when the `voice` object replaced it. Claude Code continues to read the old Boolean so that older settings files keep working. New configurations should set `voice.enabled`:

```json
{
  "voice": {
    "enabled": true
  }
}
```

When both keys are present, `voice.enabled` is the one that applies, whether `voiceEnabled` is `true` or `false`. Also, `voiceEnabled: true` isn't enough by itself: it turns dictation on only when you're logged in with a claude.ai account and your organization's policy allows voice.